**I assumed that whatever our bootstrap server returns takes effect right away. Why isn't the identity provider setting applying in Claude Desktop on 3P?**

That assumption doesn't hold for this key. `inferenceIdpOidc`, the object that defines your OpenID Connect identity provider (available since version 2.7032.0), is marked consent required. When a bootstrap server delivers its value, the value applies only after the user approves it. The exception is when machine-scoped device management set that bootstrap server's address, and the `trustBootstrapDelivery` key overrides this default behavior.

Approval concerns bootstrap delivery alone. Set `inferenceIdpOidc` in an MDM profile, the local configuration file or the Enterprise Admin Console, and no user approval is needed.